A technical writer named Tomás is preparing onboarding notes. He wants to show new hires what a finished decision looks like when one Zoom question touches embedded meetings, API calls and event notifications at once.

The `zoom-general` routing reference in the partner-built Zoom plugin (anthropics/knowledge-work-plugins) includes a sample handoff, the JSON object that the router returns:

```json
{
  "primarySkill": "zoom-meeting-sdk",
  "chainedSkills": ["zoom-oauth", "zoom-rest-api", "zoom-webhooks"],
  "confidence": 0.9,
  "rationale": [
    "primary=zoom-meeting-sdk",
    "signals={\"meetingEmbed\":true,\"restApi\":true,\"webhooks\":true,...}",
    "chained=zoom-oauth,zoom-rest-api,zoom-webhooks"
  ],
  "needsClarification": [],
  "warnings": [
    "mixed SDK + REST intent; keep SDK as primary and use REST only for resource workflows"
  ]
}
```

With meeting-embed, REST API and webhook signals present, `zoom-meeting-sdk` leads, and `zoom-oauth`, `zoom-rest-api` and `zoom-webhooks` are chained behind it. Confidence is 0.9 and `needsClarification` is empty, so no follow-up question goes to the developer. Tomás labels it an illustrative sample in his notes; its signals string is even cut short with "...".